**No extra files are needed for the report**

Once a round of eval hill-climbing (`/claude-api hillclimb` in the claude-api skill) is finished, nothing further has to be prepared before producing its HTML report. The round has already left behind `change.*` files recording what was altered, along with `results.jsonl`, `summary.json` and a `traces/` directory. Those same files are what the report builder reads, whether it is the full viewer `build-report.mjs` or the lite `build-report-lite.mjs`.